# Decision Guide: Which `thinking` Setting Fits Your Claude Model?

Extended thinking in the Claude API comes in two forms. Adaptive thinking is requested with `thinking={"type": "adaptive"}` and carries no fixed budget. The older form, `thinking: {type: "enabled", budget_tokens: N}`, sets a fixed token budget for thinking. The model you call decides which form is valid.

**Are you on Fable / Mythos 5/5.1/5.2, Opus 4.6+ or Sonnet 4.6+?** Choose adaptive thinking, which is the recommended form on all of these models.

**Does your code still send `budget_tokens`?** Remove it for Fable / Mythos 5/5.1/5.2, Opus 4.7+ and Sonnet 5+, where the parameter no longer exists and sending it produces a 400 error. On Opus 4.6 and Sonnet 4.6 it is deprecated, so adaptive thinking is the setting to move to there as well.

**Are you calling Claude Haiku 5.5?** Adaptive thinking is its only form, and it is on by default. A request to Claude Haiku 5.5 that includes `budget_tokens` fails with a 400.

**Is your model an older one that predates adaptive thinking?** Use the budget form and respect two limits: N must be at least 1024, and N must be less than `max_tokens`. In the Python SDK, a request with `max_tokens=16000` could use this value:

```python
thinking={"type": "enabled", "budget_tokens": 8000}
```

A budget of 16000 would break the second limit in that request, since it equals `max_tokens`, and a budget of 1000 would break the first.